**Design note: monitoring thinking-block mismatches in a Claude API client**

*Context.* Our service replays conversation history to Claude Fable 5.1 through the Messages API. This model has preserved thinking: each `thinking` block is signed against the history before it, and editing that history makes later blocks fail a prefix check. All requests carry the beta header `thinking-binding-controls-2026-08-01`.

*Where the monitor reads.* The report is `input_transformations`. For streamed calls the monitor takes it from the `message` object in `message_start`. It also looks at the final `message_delta`, which repeats the array only when a server-side model fallback occurred mid-stream.

*What it stores.* For each `thinking_dropped` entry it keeps the `path` next to the request body as sent, because the path indexes that `messages` array. Cost dashboards treat dropped blocks as unbilled for any `reason`, and treat `thinking_mismatch_allowed` blocks as billed, since those reach the model.

*Forward compatibility.* Entries with an unfamiliar `type` or `reason` are skipped, because additional checks will introduce new values.

*Handling `error` mode.* When `thinking.block_binding.prefix_mismatch_behavior` is `"error"`, a mismatch produces a 400 whose text includes "The block is bound to a different conversation." No output has been generated at that point. The retry layer must not resend the same body, which would fail identically.

*Optional enrichment.* When the `anthropic-thinking-prefix-mismatch` response header is present, its `pattern` (shape of the edit) and `changed_validated` (first changed path) are logged. No alert is keyed on it, since Anthropic has not published it and could alter or withdraw it.